A publishing house has a small operations tool that holds one long-lived credential and sends it with every request for Claude organization data. The next ticket asks the tool to open the text of a message that was flagged, and the developer estimates ten minutes of work: same client, same credential, one more call.

The estimate misses an exception in the Compliance API. Its other calls use one of two key types, a Compliance Access Key (`sk-ant-api01-...`, created in claude.ai) or a Console Admin API key (`sk-ant-admin01-...`, created in the Claude Console). Reading a flagged message is different, because it takes an access token instead of a key.

The tool therefore needs a second authentication path. It keeps the key for calls such as the Activity Feed and presents an access token when it reads a flagged message.